AUTONOMAD is a travel plugin listed in the Claude marketplace. Its listing describes it as a way to book flights, hotels and tours in one payment and to change those bookings when plans change, all from Claude. The headline on the listing reads: "Flights, hotels and tours booked in one payment, and changed when plans change, all from Claude".